A data engineer turned on prompt caching for her Claude API pipeline, timed it on Monday and reported an exact percentage gain. A colleague repeated the test on Tuesday, got a different figure and now suspects a bug.

Latency on the Claude API is nondeterministic and changes with service conditions, so results may not replicate from run to run. In the Claude Cookbook on latency optimization (November 2, 2026), most demos reported the median of a few runs, and results between models moved from round to round. Whether a lever helped or hurt is more reliable than exactly how much.

She should report the direction of the change with more confidence than its size, and use a median across several runs. Running more trials reduces noise but can become cost-prohibitive, so the trial count has to fit the testing budget.